A managing partner drafting rules for her associates wonders how much of a memo an AI system should be trusted to finish. Anthropic's December 2025 guidance for legal professionals, drawn from the experience of Associate General Counsel Mark Pike, is to build in human oversight, because AI can still hallucinate. The practical rules are to always verify citations and outputs, and to use AI for the first pass, triage and drafting, not final judgment. Pike's own Claude workflows route to lawyers for approval, not around them. "We know that AI systems can still hallucinate," he says, "and we want to make sure that we're verifying and checking citations to make sure the AI is not making things up."